**We moved our team to custom roles on Claude Enterprise and got the structure wrong. How do we back out?**

Roll back in this order:

1. Turn off any organization-level features you enabled as part of the migration.
2. Change the affected members back to their previous built-in role, for example User. They immediately regain that role's static permissions, and custom role permissions stop applying to them.
3. Adjust your roles and groups, then migrate the members again.

Enabling features at the organization level requires the Owner role, and changing member roles requires User Management set to Manage. If you exported a CSV from Organization settings > Members before migrating, use it as your reference for restoring access.